**Q: I'd planned to hand our new hire the `claude_api_primer` page as a beginner tutorial. "Primer" means an intro for humans, right?**

Not in this case. The page at https://platform.claude.com/docs/en/claude_api_primer is titled "API primer for Claude ingestion", and its intended reader is Claude. It is a concise guide to the Claude API, meant for the model to ingest, and Claude Platform lists it under "Resources for AI ingestion" together with llms.txt. For a person who is starting out, the closer match is Courses at https://academy.claude.com/courses, which offers step-by-step lessons on building with Claude. Your new hire can still make use of the primer by giving it to Claude when they want the model to have a compact guide to the API.